A financial advisor needs notes from client meetings, a list of tasks and follow-up emails, and one Claude-powered platform has a feature for each. Transcripts, speech-to-text corrections, summaries and notes come from AI Meeting Agents. Task items, each filled in with a title, subtasks, a description and assignees, come automatically from Smart Tasks. Draft messages that reflect meeting history and match the individual advisor's writing style come from Smart Emails. All three are core workflows of Nevis, an AI platform for wealth management.